**Message prefilling: unavailable once a format is set**

Message prefilling, in which the caller supplies the start of Claude's response, is listed as incompatible with JSON outputs on the Claude API. JSON outputs are the structured outputs feature configured through `output_config.format`, which makes the response follow a JSON schema. Any request that uses that field has to leave Claude's response unprefilled, so the two techniques can't share a single call.